After moving a personal Claude account into a Team or Enterprise workspace, you might see one of your projects show up archived and missing its recent chats. That happens when Anthropic had switched the project to the new version of projects (beta): the pre-switch version and its older chats transfer, while anything on the beta version stays behind. Projects that aren't on the new version come across with their files and project instructions, including ones made through or used with Cowork.